**Changing how a Zoom Phone extension handles calls**

An integration that needs to change call handling in Zoom Phone works one extension and one setting type at a time. It targets `/phone/extension/{extensionId}/call_handling/settings/{settingType}` with POST to add (`addCallHandling`), PATCH to update (`updateCallHandling`) or DELETE to remove (`deleteCallHandling`). Reading needs no setting type: GET `/phone/extension/{extensionId}/call_handling/settings` is the operation `getCallHandling`. These four calls make up the Call Handling tag in the Zoom plugin's Phone API reference in Anthropic's knowledge-work-plugins repository.